**Status filter set to All: reaching an archived tunnel's tokens**

The **Status** setting on the Claude Enterprise **Tunnels** page, when set to **All**, lets an Owner open an archived MCP tunnel. That matters in a compromise because archiving does not revoke the tunnel's tokens. On the archived tunnel, the Owner revokes every token listed under **Setup tokens** and **Connect tokens**, and tells the engineer about any revoke that fails. A tunnel whose banner said "This is a beta tunnel" skips this step.